**We never set `thinking` or `effort` on our Claude API calls, so we aren't paying for thinking. Correct?**

That doesn't follow. Leaving both parameters out gives you the model's default behavior, and if that default runs thinking, you have a hidden output-token line item. Nothing in your request code points to it, and the length of the visible response won't account for it.

A cost profile should establish what your exact model does when `thinking` and `effort` are both omitted. Look that up in current documentation, since defaults change across releases. Where the response carries it, `usage.output_tokens_details.thinking_tokens` meters thinking spend directly, so logged usage can confirm what is happening.